Vinoo Ganesh and John McRaven, the founders of Kepler, spent years at Palantir building data systems for defense, energy and financial firms. Before they started Kepler, they spoke with 147 financial firms, a group that included private equity firms, hedge funds and investment banks. Nearly all of the firms told them the same thing: everyone wanted to use AI for research, but nobody trusted the output. One managing director put it as a question: "How am I supposed to trust something I can't audit?"